**Q: Where do "is this action allowed right now?" checks go in a single-agent-loop-kit tool, and what comes back when one fails?**

They go inside the tool. Anthropic's single-agent-loop-kit calls them preconditions, and its tool spec template, `skill/templates/tool_spec.md`, has a field titled **Preconditions checked inside the tool**. Each check is paired with the message that the tool returns when the check fails, using this table:

```markdown
| Check | Message returned |
| --- | --- |
| | |
```

The template gives one instruction for wording those messages: write each "so the agent can act on it or explain it to the user". Since the spec is filled in before the code is written, both the checks and their failure messages are decided at that stage.